A developer who wants a Claude Managed Agents session to use a file as a resource uploads that file with the Files API. Over HTTP, the upload is a `POST` to the path `/v1/files`, which has no file ID in it. With the SDK, the same operation lives in the beta namespace and takes an object with a `file` field, written in TypeScript syntax as `client.beta.files.upload({ file })`.